Proving value before scaling is the reason that Anthropic gives a financial institution for keeping its first production AI agent to one specific use case. In its financial services guide to building autonomous AI agents, Anthropic recommends that starting point and regards the narrow pattern as a perfect fit for a first agent in production. The guide's name for this pattern is the single-agent deployment model.